When you publish a Claude Code plugin through your own marketplace, putting `.claude-plugin/marketplace.json` into a git repository is what publishes it, with no submission form involved. The time to check your work is therefore after saving the marketplace file and ahead of the push. Open a shell in the repository and validate the current directory, written as `.`, with this command:

```bash
claude plugin validate .
```